# Code review: the `env` block in a Claude Code project settings file

A pull request adds this block to the repository's Claude Code project settings:

```json
{
  "env": {
    "CLAUDE_CODE_ENABLE_AUTO_MODE": "1",
    "CLAUDE_CODE_ENABLE_CFC": "1",
    "CLAUDE_CODE_ENABLE_DEPRECATED_ADVISOR": "1",
    "CLAUDE_CODE_DISABLE_WORKFLOWS": "1",
    "CLAUDE_CODE_DISABLE_WEB_FETCH": "1"
  }
}
```

**`CLAUDE_CODE_ENABLE_AUTO_MODE`: remove.** Claude Code accepts it for compatibility with older releases, and it does nothing now. Auto mode is available by default on every provider, Amazon Bedrock, Google Cloud's Agent Platform, Microsoft Foundry, and signed-in Claude apps gateway sessions included. Those providers needed the value `1` in v2.1.158 through v2.1.206.

**`CLAUDE_CODE_ENABLE_CFC`: wrong place.** The intent is to start CLI sessions with Chrome integration on, but `1` is ignored in project and local settings. Developers can export it in their shell or pass `--chrome`. The variable overrides `claudeInChromeDefaultEnabled`, `0` starts the session with the integration off, and `--chrome` or `--no-chrome` overrides the variable and the setting alike.

**`CLAUDE_CODE_ENABLE_DEPRECATED_ADVISOR`: wrong place.** This one keeps the deprecated advisor tool usable after it turns off. Project and local settings can't deliver it, so move it to the shell, user settings, or managed settings. It needs v2.1.353 or later.

**`CLAUDE_CODE_DISABLE_WORKFLOWS`: fine.** It disables workflows, with the same result as the `disableWorkflows` setting.

**`CLAUDE_CODE_DISABLE_WEB_FETCH`: fine, with two notes.** Teammates need v2.1.285 or later. Only the WebFetch tool is switched off, and WebSearch remains available.

**Verdict:** changes requested. Delete the first entry, relocate the second and third, and keep the last two.